# Mock interviews without a transcript converter

A career-coaching startup runs practice interviews from a Rust backend. After each of Claude's questions, a helper function pulls out the words, labels them as the interviewer's and glues them to a growing history before the candidate's answer is sent. The helper is the buggiest part of the code.

The Anthropic Rust SDK, in beta, lets the request parameters carry the conversation. Built parameters have an `add_message()` method, and it accepts two things: the reply object that `create()` returned, with no conversion, and a new user message.

```rust
let reply = client.messages().create(&params).await?;
let params = params
    .add_message(reply)
    .add_message(MessageParam::user("I led a team of four."));
let reply = client.messages().create(&params).await?;
```

Claude's reply is added first and the candidate's answer second. Another `create(&params)` call then sends the longer conversation to the Claude API.